Grace runs operations for a logistics company and keeps a spreadsheet of which credentials have been added to each team's Claude setup. It drifts out of date, so she asks a developer for a Rust job that adds new entries and reports the existing ones.

The fit is `client.beta().organization().claude_tag().bundles().credentials()` in the Anthropic Rust SDK, a beta accessor for the credentials of a Claude Tag bundle. Two of its methods work on the collection path `/v1/organizations/claude_tag/bundles/{bundle_id}/credentials`. `create(CredentialCreateParams)` sends a `POST` and returns the new `BetaClaudeTagBundleCredential`. `list(CredentialListParams)` sends a `GET` and returns `Page<BetaClaudeTagBundleCredential>`.

```rust
// params is a CredentialListParams
let credentials = client
    .beta()
    .organization()
    .claude_tag()
    .bundles()
    .credentials()
    .list(params)
    .await;
```

The path includes `{bundle_id}`, so the report needs a `list` call for each bundle.